# The month-end-prep skill: purpose and place

Anthropic's small-business plugin, published in the GitHub repository anthropics/knowledge-work-plugins, includes a skill called month-end-prep. Its main job is reconciliation, which means checking that the business's bookkeeping ledger agrees with what its payment processors report having paid out. The ledger can be MYOB, NetSuite, QuickBooks, Xero or Zoho Books. The processor side covers settlements from PayPal, Shopify, Square and Stripe.

Along the way the skill flags three kinds of problem: transactions that need attention, suspicious duplicates and missing receipts. It then produces two outputs. One is a profit and loss (P&L) narrative in plain English. The other is a close packet made of an xlsx file and a one-page PDF.

The skill is one link in a longer chain. The plugin's /close-month command handles requests to close the month or the books, and month-end-prep is the first thing that command runs. Refreshing the forecast and distributing the packet come afterward and belong to the command.

Starting takes little setup. The owner connects a bookkeeping ledger and at least one payment processor, then says "let's close the month." From there the skill has Claude take the checklist in order. Every step has a completion state, and Claude is told not to move on until the current one is settled, pausing at each gate for the owner's input. When a connector is missing, the instruction is to ask for a CSV export, so that no step is silently skipped.

The plugin's README adds a caution that covers this work: the plugin does not provide financial, tax, legal or HR advice, and the owner, and where appropriate a qualified professional, should review all outputs before use.